# Design note: MCP Inspector catalog fields with limited reach

The `mcp-inspector` launcher starts one of three clients (web, CLI or TUI), and the package installs a separate experimental connection client, `mcpdo`. Some fields in a catalog entry are restricted to a client, a transport or a protocol era, so a valid setting can have no effect in a given session.

| Field | Default | Where it applies |
| - | - | - |
| `paginatedLists` | `false` | Web client only |
| `elicitCapability` | `both` | `mcpdo` only |
| `cookieJar` | `false` | Streamable HTTP and SSE |
| `suppressNotificationStream` | `false` | Legacy-era Streamable HTTP only |

**Limited by client.** `paginatedLists` retrieves lists page by page rather than aggregating every page on load, but the TUI always loads every list completely. The related `autoRefreshOnListChanged` (default `false`) decides whether `list_changed` refreshes the tools, resources and prompts lists or merely flags the indicator.

`elicitCapability` chooses the elicitation capability advertised to the server, one of `off`, `url`, `form` or `both`. Two other fields also shape what the server is told: `roots` lists the `{ "uri", "name" }` entries advertised through the `roots` capability, and `advertisedExtensions` overrides, per extension id, which extensions the Inspector advertises.

**Limited by transport.** `cookieJar` serves the case of a load balancer that routes by cookie affinity. The jar is in memory and narrow in scope: cookies end with the connection, are never written to disk, and never go to another origin.

**Limited by transport and era.** `suppressNotificationStream` keeps the Inspector from opening the standalone `GET` notification stream. It needs both conditions, Streamable HTTP and the legacy era.